Two builds of Anthropic's command-line tool carry the date 2026-06-09, and Chloe picked the first one she saw. She is a release engineer who wants to deploy a Managed Agents agent and supply a credential as an environment variable, yet her build offers no support for either.

She installed `ant` CLI 1.11.0, and she needs 1.12.0. Both versions were released on 2026-06-09, but it was 1.12.0 that added API support for Managed Agents deployments and for environment variable credentials. The date alone cannot tell the two apart, so Chloe should pin by version number: `ant` CLI 1.12.0 or later. If she later wants to manage deployments as code, version 1.30.0 (2026-09-03) added `ant apply`, which manages agents, skills, environments, memory stores and deployments that way.